**Q: Second Helm install of the same Claude Enterprise MCP tunnel. First one is on defaults. OK to leave the replica count alone on the new one too?**

No. All installs of one tunnel together may run three tunnel clients at most, and each pod runs one tunnel client. `gateway.replicaCount` defaults to 2, so two installs on defaults would total four. With the first install at 2, give the new one a single replica:

```yaml
gateway:
  replicaCount: 1
```

Merge that into the existing `gateway` key of the new install's `values.yaml`. The tunnel ID, the domain, and the routes stay the same as in the first install. The Owner creates a new connect token named for this install.